**Q: Slash command README, troubleshooting section. Which problems should it start with?**

Two are already filled in by the README template from the command-development skill, which belongs to the plugin-dev plugin in anthropics/claude-plugins-official. When a Claude Code command is not found, the advice is to ensure that the plugin is installed and enabled. When permission is denied, the advice is to check file permissions and the `allowed-tools` setting, a field in the command's YAML frontmatter. Each problem gets an Issue heading and a Solution line:

```markdown
## Troubleshooting

### Issue: Command not found

**Solution:** Ensure plugin is installed and enabled.

### Issue: Permission denied

**Solution:** Check file permissions and allowed-tools setting.
```